The text `Compliance API is not enabled for this organization` describes an organization setting and not a bad credential. It is the message of an HTTP 400 with `error.type` set to `invalid_request_error`. The key that made the request is valid; what is missing is enablement of the Compliance API for the organization, or the parent organization, that the key belongs to. Enable the Compliance API, then send the request again.